A maintenance supervisor and a production planner are arguing over whose system has the correct time for a bearing failure. According to the time-alignment reference in the `root-cause-capa` skill of Claude for Manufacturing, a plugin published by Anthropic, neither needs to concede. Of the historian, the MES, the ERP and the maintenance system it says: "None of them is wrong. They are answering different questions." The ERP, for instance, posts at transaction time, while the maintenance system records when a technician made the entry.

The danger appears when those records are laid on one timeline without reconciliation. In the reference's illustration, a bearing that failed at 14:10 sits next to a tolerance excursion at 18:10, and the four-hour gap disappears into a confident sentence about causation. The skill therefore has Claude verify alignment before running any pattern check.